Evidence citation is what makes a finding from an eval health audit actionable. In this soundness check on a test suite for Claude models, prompts or configurations, each finding points to something specific: a file, a function, a case ID or a transcript line. "Case 14's expected answer looks stale - the library changed its default in v3" meets the standard, since it names the case and gives the reason. "Some labels may be stale" does not meet it.